**Is there a way to run my Shortcut project tracking from inside Claude without clicking through the app?**

There is. Shortcut is a plugin listed in the Claude marketplace at claude.com/marketplace/plugins/shortcut. Its listing carries the summary "Manage Stories, Epics, Docs, and Workflows in Shortcut" and says that stories, epics, iterations and docs can be managed with natural language. You describe in ordinary sentences what you want done in Shortcut, and Claude carries it out through the plugin's tools. The listing page has an "Add to Claude" button, which opens in a new tab.